Halfway through a long comparison, a data scientist's script crashes. She wants to restart it without paying again for finished work and without keeping partial output. For evals that are CLIs, the sweep guide of the eval-audit-and-sweep skill ("Picking the Right Model" workshop) makes the runner resumable. It skips a cell, meaning one model-and-setting combination, only when the cell's results file holds the expected number of examples, not merely when the file exists. A restart then neither re-pays for finished cells nor accepts half-finished ones. The guide adds two related habits. Check whether the CLI already has a `--save-to` or `--output-dir` flag before resorting to diffing a results directory. Read tokens and cost from the harness's own results file, since many already record per-turn `usage` and a computed cost, rather than re-deriving them from price tables.